Fetched data, such as live readings from a weather API, still has to be turned into an answer to what the user asked. Claude does that part: once the developer's server has sent back the external information, Claude draws on it to answer the original question in a complete and informed way. Within tool use, the process that links Claude to external data sources, this closing stage is called the final response. For Claude with Amazon Bedrock, it follows the initial request, the tool request and data retrieval.